Suppose a change makes a Claude API application respond sooner, but the project has no eval that could reveal whether the answers got worse. The faster number is then only half of the required evidence, so the change is offered as a proposal and not declared a win. Readers of the timing need to see that gap as well. The claude-api skill's `/claude-api latency-optimize` workflow marks it by labeling such timings "quality not checked".